**skill-creator: what skills provide**

The skill-creator skill in Anthropic's financial-services repository lists four things that skills give Claude:

1. **Specialized workflows**, meaning multi-step procedures for specific domains.
2. **Tool integrations**, meaning instructions for working with specific file formats or APIs.
3. **Domain expertise**, meaning company-specific knowledge, schemas and business logic.
4. **Bundled resources**, meaning scripts, references and assets for complex and repetitive tasks.

A skill, in this guide's terms, is a modular, self-contained package that extends Claude's capabilities.